A vice president of engineering is drafting goals for AI-assisted development and would like to see a real target paired with real results. Anthropic's Claude Code team supplies one, reported in "The path to an AI-native SDLC" (December 17, 2026).

The team's target was for most pull requests (PRs) to merge with at most one person involved, counting the author, without an increase in reverts or incidents. It combines a speed aim with a quality condition, matching the article's advice to pick one number for each. Anthropic reports that from June to September, merged PRs to the Claude Code codebase more than doubled, while the share that had to be reverted fell by more than 40%. The vice president can borrow the form of the target: state how work should flow, then name the quality measure that must not get worse.